An agricultural sensor company wants the Rust service that writes its crop reports to reach Claude through its cloud provider. The engineer has been looking for a setting on the ordinary `anthropic::Client` that would point it there.

The Claude API Rust SDK (beta) organizes this differently. Every supported cloud platform comes with two things: a Cargo feature, which is switched on when adding the crate, and a dedicated client under `anthropic::platforms`. For Amazon Bedrock, the feature is enabled like this:

```bash
cargo add anthropic --features bedrock
```

The Rust SDK page of the Claude Platform docs lists the supported platforms. To see how a given one is set up, the engineer can open `src/platforms/<module>/mod.rs` in the crate, whose source lands under `~/.cargo/registry/src/` after installation. The platform's `Client::from_env()` or `ClientBuilder::from_env()` is the right starting point, because those find the default AWS or Google credentials.